Guides at a mountain tour operator try to connect the trip roster in claude.ai. The login step sends them to a tunnel address, and the page never loads.

The roster's connector goes through a Claude Enterprise MCP tunnel, and the problem is the sign-in URL: members' browsers need one that they can reach. The operator's developer chooses how Claude finds the OAuth endpoints and applies that method.

This team uses a Tunnel OAuth configuration, which holds the endpoints for the sign-in. There, the fix is to set **Authorization endpoint** to a sign-in URL that the guides' browsers can open. A team without that configuration fixes the URL through whichever endpoint-finding method it chose. If the tunnel is a research preview one, the instructions apply only on release 3.0.0 or later.